**Inline `!` shell commands under auto mode**

Auto mode in Claude Code changed its handling of inline `!` shell commands in version 2.1.271. When such a command belongs to a skill or a slash command, it follows default-mode permission rules instead of the classifier that auto mode uses. If no rule decides the command, it runs as a reviewed tool call.